A staff scientist drafting a plan for a plant genetics study jots down two worries and considers the job done. Phase 2 of the Risk Assessment and Assumption Analysis skill in Anthropic's Bio-Research plugin asks for much more. In this phase, Comprehensive Assumption Listing, Claude is instructed to work with the user to list every assumption the project makes from inception through conclusion. The assumptions are sorted into two categories. Type A covers assumptions about biological reality, and Type B covers assumptions about technical capability. The split reflects a real difference, since Type A facts won't change during the project while Type B capabilities can change as methods improve. For the scientist, the claim that a gene regulates the process under study belongs in Type A, and the expectation that gene editing will work in the system belongs in Type B.